# Review notes: two ways a Claude Tag channel setup can break

These notes cover Claude Tag (Claude in Slack) on the Enterprise plan, where a channel manager sets up Claude in an assigned channel without the Owner role. An access bundle is the set of credentials, domain entries, repository grants and plugins attached to a channel.

**What the manager normally controls.** In the bundle Claude created for the channel, and in any bundle the manager built for it, the manager adds, rotates, tests and removes credentials and toggles plugins. A channel with no bundle yet can get one from its manager. Bundles shared with other channels, or created by an Owner or a Claude Tag admin, are closed to the manager's edits.

**Failure 1: a cleanup removes an identity credential.** An Owner adds an AWS service identity credential to the channel's bundle. The manager, tidying up, deletes it. The deletion is permitted, but the manager can't undo it. Credentials based on Claude's own identity (mutual TLS, AWS or GCP service identity, and IAP) can't be added, changed or rotated by a channel manager. Claude is cut off from the service until an Owner or a Claude Tag admin restores the credential.

**Failure 2: the channel's own bundle is detached.** After that, the channel's managers can no longer save settings for it. They get an error stating that an administrator suspended the channel's configuration, and no replacement bundle is issued to them. Reattaching the bundle brings their access back.